Claude User (`roles/claude.user`) and Claude Admin (`roles/claude.admin`) are the two predefined Google Cloud IAM roles under which a self-hosted sandbox worker can operate on Claude Models on Google Cloud (Anthropic managed). Each of them bundles the whole set of permissions the worker requires. The third predefined role, Claude Viewer (`roles/claude.viewer`), falls short: it carries the `get` and `list` permissions on workspace resources, so `environments.processWork` and `sessions.update` are both absent from it.